**Q: I disabled memory for our whole Team organization, so the stored memory is deleted now, correct?**

No, it still exists. In Claude's legacy memory experience on Team and Enterprise plans, disabling memory at the organization level stops Claude from using and generating memory for all users, but it doesn't delete existing memory synthesis data. The memory synthesis is the summary of key insights that Claude builds from a user's chat history.

Turning memory off doesn't remove it from data exports either. If an owner later re-enables memory in Organization settings > Capabilities, Claude can use the existing synthesis again.